To send an Anthropic OpenTelemetry destination's traces back to the standard path, which is its base `endpoint_url` followed by `/v1/traces`, update the custom traces URL to `null`, which removes it. At creation time a `null` there simply counts as omitting the argument. The request headers registered on the destination survive when this URL is the only thing that changes. In the Anthropic Terraform provider, the argument is `traces.endpoint_url` on `anthropic_beta_telemetry_destination`.